# A day with the Claude in Chrome side panel

Omar is on a Team plan, where the side panel of the Claude in Chrome extension runs as a Claude Cowork session. He is choosing among three suppliers whose pages are open in Chrome.

He clicks the Claude icon in the toolbar, and the panel opens beside the page and stays there as he browses. He asks for a comparison of the three suppliers, then has Claude pull the prices into a note. Quick tasks like these are what the panel suits: Claude sees the page and can read, click, type, navigate and fill forms on it. When Omar requests a quote, he watches Claude go through the form step by step.

Claude proceeds continuously, because the panel starts in "Automatically approve" mode. It reviews each action for safety and stops to ask Omar whenever an action needs his approval. Had he chosen a different mode, future sessions would have kept it.

Next Omar wants Claude to use a spreadsheet stored on his laptop. Reading the active tab needed no setup, but local files are different. Even though the session runs in the cloud, tasks that touch local files or his computer, or that have Claude drive Chrome from another surface, require the Claude Desktop app to be open and connected. He opens it and continues.

On the train home he finds the conversation in his history on Claude Mobile. The session belongs to his Claude account and is not tied to the laptop, so the web or Claude Desktop would have served as well. His skills, plugins and connectors behave in the panel as in Cowork on desktop, and a comparison skill he saved there can run from any surface.